A game developer named Rafael added group video to a virtual museum tour. His studio's phone and desktop apps join sessions fine, but the build made in the Unity engine cannot get in with tokens from the same server.

The Video SDK Token Contract Test Spec, a reference in the Zoom plugin from Anthropic's knowledge-work-plugins repository, lists this symptom as `works native, fails Unity`. Its diagnostic is to validate that the wrapper supports the same join and token expectation for this version. The wrapper here is the layer through which the Unity client uses Zoom's Video SDK. Rafael therefore notes which version his Unity project runs and confirms that, at that version, the wrapper expects to join and handle tokens the same way the working native clients do. The check is tied to the specific version in use.